The **Workspace** dropdown, shown while creating an App Attest app integration in the Claude Console, sets which workspace is billed for an iOS or macOS app's Claude API usage. An app integration is the app's registration for App Attest, and each one belongs to exactly one workspace. The selection can't be changed later. It also has to be a workspace where Anthropic Human Review is not turned off, because App Attest doesn't work in a workspace that has it off.